**Archive Environment on Google Cloud, Anthropic managed (beta)**

Archive Environment on Google Cloud (Anthropic managed) uses the host `claude.googleapis.com`. The URL path contains the Google Cloud project, the location `global` and the workspace ID, followed by `/invoke` and then `/v1/environments/$ENVIRONMENT_ID/archive`. Authorization is a Bearer token printed by gcloud from application-default credentials. An environment archived this way cannot be used to create new sessions.

```bash
curl https://claude.googleapis.com/v1/projects/$ANTHROPIC_GOOGLE_CLOUD_PROJECT/locations/global/workspaces/$ANTHROPIC_GOOGLE_CLOUD_WORKSPACE_ID/invoke/v1/environments/$ENVIRONMENT_ID/archive \
    -X POST \
    -H 'Content-Length: 0' \
    -H 'anthropic-version: 2026-10-21' \
    -H 'anthropic-beta: managed-agents-2026-04-01' \
    -H "Authorization: Bearer $(gcloud auth application-default print-access-token)"
```